**Q: If we self-host Claude Managed Agents, what are we on the hook for running?**

Your team operates three things: the Managed Agents server, its database, and the workers where agents run their shell and file tools. With self-hosted Claude Managed Agents, which Anthropic announced in private beta on November 12, 2026, every part of the service runs in your own cloud or on-premise. That includes the harness (the component that calls Claude), the sandboxes (where the agent's code runs), the credentials, and the session history. In the hosted version on the Claude Platform, by contrast, Anthropic runs the infrastructure for you.